**Worked example: following one object through an EFS bucket**

Take an object under `safeguards-data/slab/`, a retained-data folder in a customer-held Amazon S3 bucket that the Terraform setup for Claude Platform's Enterprise Frontier Safeguards (EFS) created.

Anthropic writes it through the ingest role. The `anthropic-ingest` policy grants `s3:PutObject`, `s3:AbortMultipartUpload` and `s3:ListMultipartUploadParts` on `slab/` and `media/`, both at the top level and under `safeguards-data/`. Encryption relies on `kms:GenerateDataKey` and `kms:Decrypt`, usable only via S3. Should a multipart upload never finish, a bucket-wide lifecycle rule aborts it after 7 days.

Reading happens through `anthropic-read`, which can fetch objects and versions and list them within `slab/`, `media/`, `slab-manifest/` and the `safeguards-data/` equivalents. It decrypts through S3 only and cannot alter or remove the object.

Later the maintenance role might rewrite or soft-delete it. `anthropic-maintenance` holds `s3:PutObject` and `s3:DeleteObject` on those prefixes but no `s3:DeleteObjectVersion`. Inventory reports, which expire after 14 days, are readable to it, as is the bucket configuration. One grant, `s3:ListBucketMultipartUploads`, was unused by Anthropic when the file was written and exists so that future use needs no update.

The displaced copy is now a noncurrent version, and the lifecycle rule for its prefix expires it after 3 days. No rule expires a current version in this folder. Expired delete markers are cleared bucket-wide.

A similarly named role from elsewhere gets nowhere. The bucket policy denies S3 actions to `anthropic-efs-*` roles unless they belong to the bucket's account, have no path, and match `anthropic-efs-<role_digest>-*`, `role_digest` being the bucket's own 20 characters.